**`onStreamingJoinStatusChanged` (Zoom Video SDK for Windows)**

`onStreamingJoinStatusChanged` is a broadcast streaming callback on `IZoomVideoSDKDelegate`, the event interface of the Zoom Video SDK for Windows. It is called when a viewer's join status changes, and its single parameter is a `ZoomVideoSDKStreamingJoinStatus` named `status`. Like every other method of the delegate, it must be implemented, even if the body is empty.

```cpp
void onStreamingJoinStatusChanged(ZoomVideoSDKStreamingJoinStatus status) override {
    // Called when viewer's join status changes
}
```